**Passing a field the types don't list, and where it goes**

A chess-tutoring site wants to try a request field that the Claude API hasn't documented, and TypeScript refuses to compile the call.

In the Anthropic TypeScript SDK (`@anthropic-ai/sdk`), only the compiler objects; the library doesn't check at runtime that a request matches its type. Silence the error on that one line:

```typescript
await client.messages.create({
  max_tokens: 1024,
  messages: [{ role: "user", content: "Explain this opening" }],
  model: "claude-opus-5-6",
  // @ts-expect-error baz is not yet public
  baz: "undocumented option"
});
```

Here `baz` is a placeholder. An extra parameter usually travels in the body of a `POST` request or the query of a `GET` request. It doesn't always get sent: the SDK drops it silently on `DELETE` requests and on calls that have no query or body parameters of their own, such as `client.messages.batches.retrieve()`. Those calls need the `query` or `body` request option instead.